**Signing out of Claude for M365 and back in**

A sign-out from Claude in Claude for M365, followed by signing in again, affects the Office apps differently. Excel, PowerPoint, and Word show the same conversations as before, since signing out leaves the user's identity unchanged. Outlook is the exception: Outlook conversations held in the same storage are deleted. More generally, Claude for Outlook data is deleted whenever the user signs out or switches accounts.